**Q: I was told every call to fetch a plugin has to carry the `ce-plugins` beta header. Is that true?**

It isn't. The Get Plugin endpoint of the Claude Plugins API, `GET /v1/organizations/plugins/{plugin_id}`, accepts `anthropic-beta: ce-plugins-2026-09-01` but does not require it. Leaving it out has one consequence: the request must then send the `anthropic-version` header. This call skips the beta header and supplies the version:

```bash
curl https://api.anthropic.com/v1/organizations/plugins/$PLUGIN_ID \
    -H 'anthropic-version: 2026-10-21' \
    -H "Authorization: Bearer $ANTHROPIC_API_KEY"
```

Existing code that already sends the beta header can keep it, since the header is accepted. Either way, access is limited to Claude Enterprise organizations, and not ones with HIPAA readiness enabled.